To show "Sign in with Claude" with the Claude logo ahead of it, a page needs two pieces. One is the Claude button CSS, which styles the `claude-button` class. The other is an anchor pointing at the back-end route that starts the sign-in, with the logo written inline as SVG (abbreviated here):

```html
<a class="claude-button" href="/auth/claude"><svg ...>...</svg> Sign in with Claude</a>
```

That anchor is Anthropic's sample HTML for the Claude sign-in button, from Claude Platform OAuth, a beta that might not be suitable for production use.